`client.beta.organization.external_storage.list()` is the Python SDK method that lists External Storage, the Claude Admin API's name for registered buckets in an Enterprise Frontier Safeguards (EFS) customer-held bucket setup. It sits under the client's `beta` namespace. Passing `user_profile_ids` limits the result to a customer, and the result can be iterated directly.

```python
client = anthropic.Anthropic()

storages = client.beta.organization.external_storage.list(
    user_profile_ids=["uprof_011CZkZCu8hGbp5mYRQgUmz9"],
)

for storage in storages:
    print(storage.id)
```